To give Claude access to client glossaries, a translation agency's developer planned a custom lookup layer: one routine for listing documents, another for fetching them, a third for counting words.

Agent Skills already supply those basics. A Skill is a directory containing a `SKILL.md` instruction file plus any supporting files, and it runs in a code execution environment that provides filesystem access, bash commands and the ability to execute code. Claude moves through the directory as it would through any filesystem.

So the agency can lay out its material as ordinary files:

```
translation-skill/
  SKILL.md
  reference/automotive_glossary.md
  reference/culinary_glossary.md
  scripts/count_words.py
```

`SKILL.md` points to each glossary by its forward-slash path and says when to run the script. Network access depends on the platform: the Claude API offers none and cannot install packages at runtime, whereas claude.ai can install from npm and PyPI.